"Two numbers for one rate on the same sheet invite someone to pick the other." That is the Claude for Manufacturing plugin's stated reason for suppressing a plant profile value when the environment already supplies the rate. Its skills are instructed neither to use nor to print the profile's number, even on the internal cost sheet, and to say only by name that one exists. The rule applies whenever the rate's `MFG_*` variable is set, and that variable is itself checked by name and left unprinted.